**Address suggestions in Code**

The address box in **Code** can suggest pages from the user's last 30 days of browsing in the built-in browser of Claude Desktop on third-party (3P). This needs version 20.3155.0 or later and **Keep cookies** set to **Shared** in the pane's menu. The history behind the suggestions stays on the device in encrypted form, and HIPAA-ready organizations on the Enterprise Admin Console have none stored. Deletion comes sooner than 30 days when a shorter period is set in `codeSessionRetentionDays`.